# Scoping a read-only browser driver in Python

A price-comparison agent needs Claude to open pages and read them, and nothing more. With the browser toolset in Anthropic's Python SDK (beta), a driver for that job can stay small.

**Step 1: subclass and choose.** A driver is a subclass of `BetaAbstractBrowserToolset20260801`. Its members are the individual browser actions that Claude can call, and you override only those your browser supports. This agent takes `navigate`, `get_page_text`, `screenshot` and the four tab members.

**Step 2: leave the rest alone.** Whatever you skip, such as `left_click`, goes to the API marked as disabled. Should a call to it arrive regardless, the SDK answers with an error and the run carries on. One exception applies: overriding `execute` changes which members are sent as disabled, because the SDK then counts every member as implemented.

**Step 3: take typed input.** Every member is handed the call context and an input object. For `navigate`, the type is:

```python
from anthropic.types.beta import BetaBrowserNavigateInput
```

**Step 4: return the right thing.**

- `navigate` returns a `BetaBrowserNavigateResult`.
- `screenshot` returns a `BetaScreenshotResult`, as `zoom` would.
- `get_page_text` returns a string. So would `read_page`, `find`, `read_console`, `read_network` and `javascript_exec`.
- `new_tab` and `switch_tab` each return a tab entry, `list_tabs` returns a list of them, and `close_tab` returns nothing.
- Any member outside these groups, if you add one later, returns either nothing or a single line of text.

**Step 5: honor `tab_id`.** Comparing two shops means two open tabs. Wherever a member accepts a `tab_id`, look up that tab and act on it. Falling back to whichever tab is in front breaks the toolset's rule and would hand Claude the wrong shop's prices.